# Self-check: seats, single sign-on and keys in Claude Enterprise

Answer each question before reading the response. All four concern the Admin API as used by a Claude Enterprise (claude.ai) organization.

**1. An invite was sent two days ago and nobody accepted it. Does it cost the organization a seat?**

That depends on the plan. Where the seat pool is finite, an invite in the `pending` state occupies a seat until it is withdrawn or expires. Where the plan has no seat pool, the invite uses up nothing.

**2. Name the two kinds of request that no single sign-on configuration blocks.**

Reads are the first. Signing a member out everywhere, a beta operation sent as `POST /v1/organizations/users/{user_id}/sign_out`, is the second. Both function in whichever single sign-on mode the organization uses.

**3. Put these offboarding steps in order for a leaver who created Admin API keys: delete the old keys, switch integrations, create replacements. Why are they needed?**

Create the replacement keys, point the integrations at them, and delete the old keys last. The work is necessary because a key's secret goes on working for any person who holds a copy of it.

**4. Where is an old Admin API key deleted?**

There are two places. In claude.ai, open **Organization settings**, choose **API** (https://claude.ai/admin-settings/api-access) and use the **Keys** section. Alternatively, use the API keys page of admin.claude.com at https://admin.claude.com/api-keys.